# Briefing for the migration owner: your part in Step 1 of the Claude Code Migration Kit

You are about to run `prompts/01-dependency-map.md` from the Claude Code Migration Kit, which has Claude build a map of file dependencies with a script and then verify it. Several points need your input or your attention.

**What you supply.** Three placeholders need values: `[your dependency mechanism]`, `[crate / package / module]` and `[reviewer model]`. The last comes from the Model plan signed off at the feasibility gate.

**Why the boundary placeholder matters.** The file graph gets condensed to the crates, packages or modules of the target and tested for cycles a second time. Files can be free of cycles while their partition into packages is not, and the compiler enforces the partition.

**Why the model placeholder matters.** Two "skeptic reviewers" check the map in parallel, with separate contexts and disjoint samples, on the model you name. If they inherit the session default instead, the prompt counts that as a deviation and requires it to be logged.

**What you pay for.** Running two contexts costs double, and the prompt calls this the point. Its stated grounds, with a pointer to RUN-NOTES, are that adversarial review rather than first drafts produced the catches in the kit's dogfood map and inventory.

**When the decision returns to you.** After three failed review rounds, or sooner when the same category of miss keeps recurring, Claude is to stop and bring you the misses. According to the prompt, that pattern usually means the dependencies aren't statically discoverable. Choosing a response is then yours, and the prompt does not want another script patch in its place.